Crossword solvers using a hint app expect a one-line nudge, and the developer would like Claude Mythos Preview to answer without reasoning first. She copies a setting from another project, `"thinking": {"type": "disabled"}`, and the Claude API rejects the request with a 400 `invalid_request_error`.

Claude Mythos Preview has no off switch for thinking, the reasoning a model does before it answers. The model always thinks, so the way to get less thinking from it is the effort level, which is set in `output_config.effort`. She deletes the `thinking` parameter from the request body and picks a lower level:

```json
{
  "output_config": {"effort": "low"}
}
```

With `thinking` absent, Claude Mythos Preview defaults to adaptive mode. If the hints must come with no up-front thinking at all, the app needs a different model, one that can turn thinking off.